**Q: I heard the ticket-triage skill comes with starter replies per category. True? What do the bug and how-to ones say?**

True. The skill, in Anthropic's customer-support plugin, includes initial auto-response templates by category. The Bug template acknowledges the specific impact, states the priority logged, offers any workaround and promises an update within the SLA (service-level agreement) timeframe:

```
Thank you for reporting this. I can see how [specific impact]
would be disruptive for your work.

I've logged this as a [priority] issue and our team is
investigating. [If workaround exists: "In the meantime, you
can [workaround]."]

I'll update you within [SLA timeframe] with what we find.
```

The How-to template gives a direct answer or documentation link, adds steps for more complex questions and invites follow-ups:

```
Great question! [Direct answer or link to documentation]

[If more complex: "Let me walk you through the steps:"]
[Steps or guidance]

Let me know if that helps, or if you have any follow-up
questions.
```